# Four prompt caching terms, defined

This glossary covers prompt caching in the Claude Messages API, the feature that lets a request resume from a prompt prefix processed earlier.

**Cache breakpoint.** A position in the prompt marked with a `cache_control` parameter, such as `{"type": "ephemeral"}`. One prompt can carry no more than 4 of them. Setting a breakpoint is free, and a prompt with four is priced by the same rules as a prompt with one: charges come from content written to the cache, content read from it and ordinary uncached input tokens.

**Cache key.** The cryptographic hash computed over the prompt up to the cache control point. Only a request whose prompt is identical up to that point can reach the entry. Two organizations never share a cache, even if they send matching prompts, and some platforms also separate caches by workspace inside one organization. It is safe to put `cache_control` anywhere in a prompt.

**Lookback window.** The range within which an earlier cache entry can still be found from the current breakpoint. When a conversation grows so much that the breakpoint sits 20 or more blocks beyond the most recent cache write, that earlier entry is out of range. A single breakpoint stops being enough in this situation, and more than one is needed.

**TTL (cache lifetime).** The minimum time an entry stays available, 5 minutes by default and renewed on each use. The clock starts when the request that writes or reads the entry starts, not when its response ends, so the usable window equals the lifetime minus generation time. A 1-hour TTL is available when 5 minutes is too short, as when a long response could push the next request past expiry.